Configuring fallback twice for one Claude request, once on the client and once in the request itself, stops the call locally: the SDK reports an error before anything is sent. The conflict is between the beta client-side fallback middleware and the `fallbacks` request parameter, since both perform the same job. A request that needs to keep `fallbacks` should go out from a client without middleware; otherwise, delete the parameter and let the middleware do the retrying.